The turn in progress in a Claude API conversation can span several requests, as in a tool loop, and its thinking is counted in two ways. Thinking produced by the current request counts toward `max_tokens`, occupies the context window and is billed as output. Thinking carried over from earlier requests of that same turn still occupies the context window, but it is billed as input and is left out of the `max_tokens` count.